**Q: I haven't set up the MCP server for the clinical-trial-protocol skill. It'll just fall back on some other research method, right?**

It won't. The clinical-trial-protocol skill in Anthropic's anthropics/healthcare repository requires an MCP (Model Context Protocol) server for protocol research, and it states: "No fallback available - MCP server is required for protocol research". An unavailable server is detected in Step 1, the step that researches similar trials, FDA guidance and published protocols. At that point the skill displays an error with installation instructions. You can then install the MCP server and retry.